A math interventionist who moved from Texas to Oregon keeps a folder of state standards documents open while planning, copying passages into chats and guessing which earlier skills a struggling fourth grader may have missed. The Learning Commons connector addresses both chores. It is included in Claude for Teachers, Anthropic's free offering for verified US K-12 educators.

Through this connector, Claude has the academic standards of all 50 US states, so his new state is covered just as his old one was. It also supplies the prerequisite skills that sit beneath those standards, which is what he needs when tracing a gap backward, along with curriculum context.

If he uses Claude inside a district's Claude for Teachers organization, the district's admins decide which connectors are available to him.